**Confluence v1 search endpoints under `/rest/api/`**

Three v1 endpoints handle search in Confluence Cloud, and each takes a query in CQL, the Confluence Query Language. `/rest/api/content/search` looks through content, `/rest/api/search` looks through everything, and `/rest/api/search/user` looks for users. The API reference in the confluence plugin of Anthropic's claude-tag-plugins repository directs callers to them because the v2 API has no search endpoint.

```
GET /rest/api/content/search
GET /rest/api/search
GET /rest/api/search/user
```